**Questions about comments on the Security posture page in claude.ai**

The Security posture page, headed **Security Center**, lets members attest and save comments. **Can view** and **Can manage** below are settings in the **Security posture** row on a custom role's **Admin permissions** tab.

*Does a read-only member see fewer comments than an Owner?*
No. Role has no effect on which comments are displayed. A member with either **Can view** or **Can manage** sees each comment that the page would show an Owner.

*Are older comments hidden from someone who was just given access?*
They are visible. Comments saved before the grant appear, as do comments written by other members. So do "reasons", the page's name for comments on an accepted risk for an automatic control or an information-only control.

*Can one member change another member's comment?*
With **Can manage**, yes. That setting permits replacing and deleting comments no matter which member saved them.

*What happens to a comment when its attestation is cleared?*
The comment is deleted, and the deletion is permanent. The result is identical whoever performs the clear.

*The page refused to save my attestation. Would an Owner get it through?*
Not if the comment caused the refusal. The page can decline to save an attestation because of its comment, and those refusals ignore role, so an Owner meets them too.

*Does a Can manage custom role work for any member?*
Only for a member whose role type on the Members page is **Custom**. For other types, **User** and **Admin** among them, custom roles provide no access to the page.